**Practice problems: roles in self-hosted Claude Managed Agents**

Assume a self-hosted Claude Managed Agents server with single sign-on. It assigns each caller a role from the groups in the caller's OpenID Connect (OIDC) token, using this list in the issuer entry of its settings file:

```yaml
roles:
  - group: platform-leads
    role: admin
  - group: integrations
    role: developer
  - group: all-staff
    role: user
```

**1. Mei's token lists `all-staff` and `integrations`. Which role applies?**
`developer`. When several entries match, the server takes the highest role.

**2. A contractor's token lists only `vendors`. What does the server return?**
A `403`, because no entry matches. The log line contains `token holds no role`.

**3. Mei tries to delete an unused environment. Is that within her role?**
No. Creating, changing, and deleting environments, and creating their keys, belong to `admin` and to the server API key. As a `developer` she can list environments, read them, and run sessions in them, exactly as a `user` can.

**4. The server forwards session metadata to another service in request headers. Tom, in `all-staff` only, sets one of the forwarded keys. What happens?**
He gets a `403` error. Mei could set the same key to any value. The receiving service might rely on that value, so `developer` is for people trusted to choose it, and everyone else gets `user`. The rule also covers metadata forwarded in agent tokens.

**5. Someone proposes changing the first group to `"platform-*"`. What is the objection?**
`admin` should map to exact group names. An administrator can start a session with any user's vault, so the role suits only groups trusted with every user's MCP tokens.